Before a product launch, Santiago, a capacity planner at a travel startup, is asked how much traffic the company can send to Claude. He needs the caps that apply to the company as a whole, and he would like to read them from a script.

The Claude API's List Organization Rate Limits endpoint, one of the beta Organization endpoints, gives him that:

```
GET /v1/organizations/rate_limits
```

It lists the Messages API rate limits for the organization. The path takes no ID, so the call is the same every time Santiago runs it.

The organization-level list is distinct from the workspace-level one. If a teammate later asks about a single workspace, the matching call is List Workspace Rate Limits, `GET /v1/organizations/workspaces/{workspace_id}/rate_limits`. For the launch question about the organization's Messages API limits, the shorter path is the one to use.